The Level 2 answer prompt in the Claude Cookbook retrieval augmented generation (RAG) guide, published July 2, 2024, is a Python f-string. It places the question in `<query>` tags and the retrieved context in `<documents>` tags. It then instructs Claude to stay faithful to the context, deviate only when 100% sure, and skip preamble.

```python
prompt = f"""
You have been tasked with helping us to answer the following query:
<query>
{query}
</query>
You have access to the following documents which are meant to provide context as you answer the query:
<documents>
{context}
</documents>
Please remain faithful to the underlying context, and only deviate from it if you are 100% sure that you know the answer already.
Answer the question now, and avoid providing preamble such as 'Here is the answer', etc
"""
```